**Windows-MCP: latency between actions**

Windows-MCP, an MCP server that lets AI agents act on the Windows operating system, lists "Real-Time Interaction" among its key features. Its Claude marketplace listing states that typical latency between actions ranges from `0.2` to `0.9` seconds. The figure depends on three factors: system load, the applications that are active, and the inference speed of the large language model (LLM).